Mismatches between incoming documents and an investment firm's records can be flagged for the operations team once the documents are in structured form. Portfolio-company reporting packs, notices and confirms, meaning confirmations of trades, are converted by Claude into structured terms and then checked against what the firm has recorded. This workflow is one that Anthropic describes for middle-office operations in "The AI Investment Firm".